**Q: I added `aws:SourceAccount` to our key policy to tighten it, and now the key won't attach in Claude Platform on AWS. Why would an extra condition break things?**

Anthropic's calls to your key send only the source ARN. For that reason, an `aws:SourceAccount` condition in the key policy is one of the causes of a failed attach for customer-managed encryption keys (CMEK) on Claude Platform on AWS.

Remove the `aws:SourceAccount` condition from both service principal statements in the key policy, since taking it out of just one isn't the full fix. Keep the `aws:SourceArn` condition in place. Once the policy is updated, click **Save** again to attach the key.